**Two reference pages, two questions: naming a Claude model and tracking its lifespan**

An application built on Claude Platform depends on a model in two ways. Its code has to name the model correctly, and the model has to remain available. Anthropic covers these concerns on separate pages, and each page answers its own kind of question.

*Naming.* Claude Sonnet 5 is called `claude-sonnet-5` on the Claude API, `anthropic.claude-sonnet-5` on Amazon Bedrock, and `global.anthropic.claude-sonnet-5` on Amazon Bedrock (bedrock-runtime). Such a string is a model ID. The rules behind these strings are on the "Model IDs and versioning" page at https://platform.claude.com/docs/en/about-claude/models/model-ids-and-versions, which describes how model IDs work and also how aliases and pinned snapshots work. A developer who is unsure what an alias or a pinned snapshot means for an application should start there.

*Lifespan.* Whether a model is still supported, and how long Anthropic commits to keeping it available, are matters of lifecycle status and retirement commitments. Both appear on the "Model deprecations" page at https://platform.claude.com/docs/en/about-claude/model-deprecations. That page spans every Claude model, so a legacy model is listed there alongside the others. Claude Sonnet 5 is an example: it was released June 30, 2026, its status is Active (legacy), and its retirement is not sooner than June 30, 2027. It is still available, although Anthropic suggests considering a migration to Claude Sonnet 5.6, the current Sonnet model.

| Question | Page |
| :---- | :---- |
| How do IDs, aliases, and pinned snapshots work? | Model IDs and versioning |
| What is this model's lifecycle status? | Model deprecations |
| What retirement commitment applies to it? | Model deprecations |